Instruction files reach Claude's context in Claude Code at more than one moment. Some `CLAUDE.md` and `.claude/rules/*.md` files load eagerly as the session begins. Others load lazily, for example once a rule's `paths:` frontmatter matches or once Claude accesses a subdirectory with its own nested `CLAUDE.md`. A hook can observe all of these loads, plus direct reads of `AGENTS.md` on v2.1.346 or later, by registering for the `InstructionsLoaded` event.